# Code review: counting local sessions by product

This Python draft calls the Claude Compliance API endpoint `GET /v1/compliance/apps/sessions/local` over plain HTTP with the `requests` library.

```python
body = requests.get(URL, headers=HEADERS, params={"limit": 1000}).json()
for s in body["data"]:
    counts[LABELS[s["product_surface"]]] += 1
```

**The limit is out of range.** `limit` allows 1 through 500 and defaults to 100.

**Only one page is read.** The loop must pass `next_page` back as `page` until it is null. Cursors are prefixed `page_` and move forward only; there is no reverse cursor. Do not parse them, since the format may change without notice.

**The lookup can fail.** `product_surface`, which names the product where the session ran, is null when the surface was not recorded. New values also appear as coverage expands, and unrecognized ones should be treated as opaque. Known values include `cowork` (Cowork in Claude Desktop on the user's machine), `claude_code`, `claude_science` and `claude_in_chrome` (the built-in chat of the Claude in Chrome extension).

**`office_agents` does not always mean Microsoft.** The suffixes `excel`, `powerpoint`, `word` and `outlook` after `office_agents/` indicate Claude for Microsoft 365, whereas `google_docs`, `google_sheets` and `google_slides` indicate the Claude add-ins for Google. Bare `office_agents` could be either family, with the app unidentified.

```python
import os
from collections import Counter
import requests

URL = "https://api.anthropic.com/v1/compliance/apps/sessions/local"
HEADERS = {
    "anthropic-version": "2026-10-21",
    "Authorization": f"Bearer {os.environ['ANTHROPIC_COMPLIANCE_API_KEY']}",
}

counts = Counter()
params = {"limit": 500}
while True:
    response = requests.get(URL, headers=HEADERS, params=params)
    response.raise_for_status()
    body = response.json()
    for s in body["data"]:
        counts[s["product_surface"]] += 1  # raw value; None is allowed
    if not body.get("next_page"):
        break
    params["page"] = body["next_page"]
```